**Keeping your effort level when Claude Code changes models on its own**

The effort level you are working at now survives a change of model that you did not ask for. Before Claude Code 2.1.287, the incoming model's default effort would take over; from that release, your existing level stays in place. The case covered is the automatic model switch that happens after a message is flagged.